Whether a Bundle is attached to a single Slack channel or to a Slack workspace can be read from one String in Terraform. The value "slack_channel" corresponds to the first case and "slack_workspace" to the second, and those two are the only available values listed. A configuration does not set this field, as it is read-only. It is the `type` attribute of the Anthropic Terraform provider's `anthropic_beta_claude_tag_bundle_target` data source.

```hcl
data.anthropic_beta_claude_tag_bundle_target.example.type == "slack_workspace"
```